"credential injection temporarily unavailable; retry the request" is an HTTP 503 that Claude can report in Claude Tag when it uses a federated agent access connection, and it signals a brief outage. Ask Claude to retry after a minute. If a single connection keeps failing this way, check that your authorization server or cloud provider is reachable and healthy, and then contact your Anthropic account team.